**Who signs off on a Claude plugin I submit, and how do I hear back?**

*Our organization uses Requires review for publishing. Can a person OK their own request? And do reviewers have to wait in line too?*

With the **Publishing** setting on **Requires review**, an Owner approves or denies each plugin submitted to the organization's library, and you get the decision by email. You can't approve your own submission. Reviewers have a different path: if you're someone who can approve what members publish, your own plugin can skip that review. Publishing a plugin to the organization with **Publish to org** is available on Claude Team and Enterprise plans.